Before a populated investment banking deck is handed over, one more check remains: a pass through the Final Quality Checklist. This step comes after data extraction, content mapping, slide population and the validate-and-fix loop. Anthropic's financial-services repository on GitHub sets it out as Phase 5, Final Verification, the closing phase of the template population workflow in the Pitch Agent plugin's pitch-deck skill, which instructs Claude to complete the checklist ahead of delivery.